Mei-Ling maintains a small internal dashboard, and one panel is supposed to show the certificates attached to a given tunnel in her organization's Claude API setup. The colleague who built it has left, and she needs to identify the request behind the panel.

In the Claude API's beta organization reference for MCP tunnels, that job belongs to List Tunnel Certificates, which is a GET request:

```
GET /v1/organizations/tunnels/{tunnel_id}/certificates
```

The path names a tunnel through `{tunnel_id}` and ends at `certificates`, with no certificate identifier after it. Create Tunnel Certificate has the identical path but uses POST, so the method is what tells Mei-Ling which operation a line of code performs. The reference labels List Tunnel Certificates **Deprecated**, so her panel depends on a deprecated endpoint if it makes this call.